Markdown is the input format named in six tools of the xTiles plugin, which is listed in the Claude marketplace. For a project, the tool is `xtiles_create_project_from_markdown`, and for a view it is `xtiles_create_view_from_markdown`. Tiles have four creation tools. Two refer to views: `xtiles_create_tiles_from_markdown_by_view` and `xtiles_create_tiles_from_markdown_in_view`. The remaining pair refer to planners: `xtiles_create_tiles_from_markdown_in_my_planner` and `xtiles_create_tiles_from_markdown_in_project_planner`.